# Three emitters behind one tool runner trace

Your application, the Anthropic SDK, and the Claude API each write part of the OpenTelemetry trace for a Messages tool runner call. The tool runner is the SDK helper that executes your tools and passes the results to Claude.

- Server spans and their children come from the Claude API.
- Client spans, `anthropic.custom_tool_use`, and `anthropic.messages.tool_runner` come from the SDK, and they exist only after you set up SDK tracing.
- A span that wraps the call, named something like `answer_question`, comes from your code.